Information about when a skill should be used does not belong in the body of its SKILL.md file. All of it goes in one field, alongside a statement of what the skill does, and it should spell out specific contexts for use. The `skill-creator` skill in Anthropic's anthropics/claude-plugins-official repository gives the reason: that field, `description`, is the primary mechanism by which a skill is triggered.